The treasurer of a small nonprofit wants to pay once a year, ideally by bank transfer, and expects to hire two people in the spring. Claude's plans differ on each point. Per Anthropic's pricing page, Pro and Team bill monthly or annually, Max and Ultra bill monthly only, and Enterprise (self-serve) and Enterprise (sales-assisted) bill annually.

Every paid plan accepts credit cards. ACH, a form of bank transfer, is available only on the two Enterprise plans. Adding seats midterm is allowed on Team and both Enterprise plans, and it is not applicable to the individual plans.

Team would give him annual billing and room for the spring hires, but he would pay by credit card. To have annual billing, ACH and midterm seats together, he needs one of the Enterprise plans.